Sensor alerts from a greenhouse arrive at a Python service built entirely from `async def` functions. Its author wants Claude to turn each alert into a plain sentence and needs a call that can be awaited like the rest of the code.

The Anthropic Python SDK provides `AsyncAnthropic` for asynchronous use. The method is still `messages.create`, with `max_tokens`, `messages` and `model`, and it is preceded by `await`:

```python
import asyncio
from anthropic import AsyncAnthropic

client = AsyncAnthropic()


async def main() -> None:
    message = await client.messages.create(
        max_tokens=1024,
        messages=[{"role": "user", "content": "Explain: humidity 95% in bay 2"}],
        model="claude-opus-5-6",
    )
    print(message.content)


asyncio.run(main())
```

The awaited call lives inside `async def main()`, and `asyncio.run(main())` starts it. The reply is available in `message.content`.